# How to Carry Peer Data into a DCF with the financial-analysis Plugin

The DCF (discounted cash flow) command in the financial-analysis plugin of Anthropic's anthropics/financial-services repository builds trading comps before any valuation work. It instructs Claude to load `skill: "comps-analysis"` first and `skill: "dcf-model"` second. The handoff between them runs as follows.

**1. Build the peer set.** With the comps-analysis skill, identify 4-6 comparable public companies.

**2. Collect the numbers.** Pull each peer's operating metrics (revenue, EBITDA, margins, growth) and valuation multiples (EV/Revenue, EV/EBITDA, P/E). EV is enterprise value, EBITDA is earnings before interest, taxes, depreciation and amortization, and P/E is price to earnings.

**3. Summarize statistically.** Calculate the median and the 25th and 75th percentiles.

**4. Capture four key outputs.** The median EV/EBITDA multiple informs the exit multiple used for terminal value. The median EV/Revenue multiple serves as a sanity check on what the DCF produces. Peer growth rates act as the benchmark for revenue projections, and peer margins do the same for margin assumptions.

**5. Feed the DCF.** Once the dcf-model skill is loaded, the command gives this mapping from comps to model assumptions:

| Comps Output | DCF Input |
|---|---|
| Peer median EV/EBITDA | Terminal exit multiple range |
| Peer 25th-75th EV/EBITDA | Sensitivity analysis range |
| Peer median growth rate | Benchmark for revenue assumptions |
| Peer median EBITDA margin | Target margin in terminal year |
| Peer median P/E | Cross-check implied P/E from DCF |

EV/EBITDA appears twice in the table: its median shapes the terminal exit multiple range, while the span between its 25th and 75th percentiles sets the range for sensitivity analysis.